Effort on Claude Opus 5.6 is the main control for how much the model thinks and what a request costs, because its adaptive thinking is always on. The model, intended for long-running agentic coding and knowledge work, supports `low`, `medium`, `high`, `xhigh` and `max`. Start at `medium`, the default, and state it explicitly, as in this Python argument:

```python
output_config={"effort": "medium"}
```

Then test the other levels on your own tasks. Use `low` where quality holds, and go higher where the quality gain justifies the cost.